After pointing her trivia-question generator at Claude Sonnet 5.5, a game developer sees every request fail with a 400 error. Her shared request builder has long attached a `temperature` value to each call, whatever the model.

That field is the cause. Setting `temperature`, `top_p` or `top_k` in a request to Claude Sonnet 5.5 (`claude-sonnet-5-5`) returns a 400 error. The request is refused, and any one of the three parameters is enough to trigger it. Swapping `temperature` for `top_p` or `top_k` therefore produces the same failure.

The fix is to leave all three fields out of requests to Claude Sonnet 5.5. She should look through her wrapper code and configuration defaults for any place that adds them automatically, and make the builder omit them whenever the target model is `claude-sonnet-5-5`.